**Q: We once discovered that some Claude Code sessions had been exporting no telemetry at all and nobody had noticed. We use `otelHeadersHelper`. Is there any signal when it breaks?**

There is, starting with Claude Code 2.1.275 (September 17, 2026). That release added a warning at startup that appears when a configured `otelHeadersHelper` fails. Its purpose matches your situation: sessions that would silently export no telemetry get noticed.

Two details define its scope. The warning is tied to having `otelHeadersHelper` configured and failing, and it shows when the session starts, so startup is the moment to look for it. Check each machine with `claude --version` to see whether it has 2.1.275 or a later version.